**Keeping the Linear connector out of some channels**

If Claude should use Linear in only some workspaces or channels, the time to plan for it is before the connector is saved in Claude Tag. Saving takes effect at once and covers all workspaces and all channels. This behavior applies to the first credential added for a service, Linear included, from the **Claude's connectors** tab under Organization settings > Claude Tag.